**How a gateway finds its Microsoft Foundry endpoint**

An address such as `https://example-foundry.services.ai.azure.com` doesn't need to be typed into `gateway.yaml`, because a Claude apps gateway builds it from the Microsoft Foundry resource name. Sovereign clouds, Azure Government among them, are the case for replacing the derived address, which the optional `base_url` field does. The resource name goes in `resource`, on an `upstreams` entry whose provider is `foundry`:

```yaml
  - provider: foundry
    resource: example-foundry   # https://example-foundry.services.ai.azure.com
    auth: { use_azure_ad: true }
```